**Q: MCP event webhooks are HMAC-signed, so nobody can abuse them to attack my endpoint, right?**

Only half right. In SEP-3415, the MCP Events Extension (created 2026-10-05, Final), the client supplies a secret for each subscription. A valid HMAC therefore proves that a delivery is for a subscription your endpoint originated, which is stronger than proving it came from the server. That stops third-party deception.

Flooding is a different attack, and the HMAC doesn't stop it. An attacker can create a subscription that points at a victim's URL, and the victim still receives every POST, whether or not the signature checks out. The proposal closes that gap separately with mandatory endpoint verification, a consent step that has to succeed before webhook delivery is activated.